**Claude says you must be a GitHub organization owner, but you already are one**

An existing owner of a GitHub organization can still be told by Claude that ownership is required to link GitHub. This misleading error may show up at claude.ai/admin-settings/source-control, which is Organization settings > Git providers, when the Claude organization has zero data retention (ZDR) turned on for Claude Code. ZDR prevents the Claude GitHub App from being linked regardless of the person's owner status.